Gradial's orchestration engine takes a task assigned by a marketer and breaks it into subtasks. Examples include building a landing page from a Figma file, executing a content update from a Jira ticket, and creating page variants for experimentation. According to Anthropic's case study on Gradial and Claude Opus 4.7, Claude often handles the work requiring detailed instruction-following: authoring content into specific content management system (CMS) components while respecting governance constraints and design system specifications.